**I assumed we could have each developer paste the Claude for Government gateway settings into their personal Claude Code settings. Is that good enough?**

It isn't, because settings placed there are not enforced. Claude Code's managed settings for Claude for Government are enforced from only three kinds of location: a system file, a macOS configuration profile, or a machine-level Windows policy. Whoever does the rollout needs the ability to place a system-level file or policy on each device.

Once the settings are delivered that way, a value for the same key in a user's own settings cannot override them. A developer who sets a different `forceLoginMethod` in personal settings, for example, still gets the managed value. This applies to the Claude Code command-line tool, which is in early access in Claude for Government.